A potter who sells mugs and bowls on Etsy has eighty listings and dreads opening each one whenever something has to change across the shop. She wants to make one change to many items together, and she wants a way back if it goes wrong.

Bulk Edit Listings for Etsy, a plugin in the Claude marketplace, is made for this job. It changes prices, adds tags, sets category, colour or occasion, and switches the shipping profile on many Etsy listings at once. The potter can see every listing before and after the change. She can also schedule the change for later, and she can undo edits afterwards. To get it, she uses the "Add to Claude" link on the plugin's marketplace page.